Claude Cowork, Anthropic's tool that works with local files and completes tasks autonomously, is being built out as a working assistant in the CEO office of Advantage Solutions. Chief AI Officer Bethany Miles leads that work, according to Anthropic's case study. The assistant takes on day-to-day execution, and the intended result is that Miles and CEO Dave Peacock have more time for higher-order work.